`AWS_REGION` is the environment variable that sets the AWS region for an SDK client of Claude in Amazon Bedrock (the `bedrock-mantle` endpoint). It is the alternative to passing the region at client creation, as this Python code does:

```python
from anthropic import AnthropicBedrockMantle

client = AnthropicBedrockMantle(aws_region="us-east-1")
```

When the region is neither passed nor set in `AWS_REGION`, the client tries `AWS_DEFAULT_REGION`. That fallback applies to every SDK language except Java.